Who is speaking and what they say are the two things a message to Claude records, and PHP expresses them as an associative array. With the Anthropic PHP SDK, `'role' => 'user'` identifies the speaker and `'content'` holds the text. That array is nested inside an outer array, which explains the double brackets in a one-message request. The outer array is what the create call receives in its `messages:` named argument.

```php
$message = $client->messages->create(model: Model::CLAUDE_OPUS_5_6, maxTokens: 1000, messages: [['role' => 'user', 'content' => 'How is hydrogen stored?']]);
```